**What role do I need before I can set up the Claude Compliance API? I'm trying to work out who on our team to ask.**

The role depends on where the setup happens:

- **Claude Console:** organization admin.
- **claude.ai:** primary owner or organization owner.
- **admin.claude.com:** parent organization owner.

Someone who holds the matching role can do the work directly, because Claude Enterprise organizations and eligible standalone Claude Console organizations have self-service access to the Compliance API. Note the word "eligible": a standalone Console organization, meaning one with no parent organization above it, might not qualify for self-service enablement. Find out first which product your organization uses, then look for the person with the role listed for it.